**Q: In the Cookbook's thinking-plus-tools demo, what happens when Claude asks about a city or topic that the fake tools don't cover?**

Both tools still return a value, so Claude Sonnet 5.5 receives a tool result either way. In the Claude Cookbook notebook "Extended thinking with tool use", the Python mock `weather` function looks the city up in its `weather_data` dict and falls back to an error object:

```python
return weather_data.get(location, {"error": f"No weather data available for {location}"})
```

The mock `news` function keeps its normal `headlines` shape and returns a placeholder when no category matches:

```python
return {"headlines": ["No news available for this topic"]}
```

Either value is serialized with `json.dumps` and sent back as the `content` of a `tool_result` block, the block that answers Claude's tool request, just like a successful lookup.